**Q: I've always attached our quality requirements to the purchase order once we pick a supplier. Does the Claude for Manufacturing plugin expect them earlier than that?**

Yes. The supplier-quote-request skill in the Claude for Manufacturing plugin (GitHub repository anthropics/claude-plugins-official) has a reference file, `quality-clauses.md`, that puts them in the quote request itself rather than in the purchase order afterwards. That file defines quality clauses as the requirements a supplier must meet to be allowed to ship a given part. Its reasoning is that the clauses are part of the price. A supplier who bids without seeing them is, in the file's words, "quoting a different job", so the number that comes back does not describe the work the plant will actually order.